The sign-out endpoint, `POST /v1/organizations/users/{user_id}/sign_out`, is part of the Claude Admin API and is in beta for Claude Enterprise organizations. It ends a member's Claude sign-ins on all browsers and devices while leaving them in the organization, and it needs a key with the `write:members` scope. Typical uses are a lost or stolen device, a security incident, and an account investigation ahead of a removal decision. Its reach is wider than one organization: the person's entire Claude account is affected, including sessions in other organizations and on an individual plan.